**A teammate insists that any responsive card grid needs media queries. True?**

Not for most card grids, according to Anthropic's article "Build responsive web layouts" (October 10, 2025). It says that for most card grids, CSS Grid with the following declaration provides the most flexible responsive behavior without media queries:

```css
grid-template-columns: repeat(auto-fit, minmax(300px, 1fr));
```

The article ties `auto-fit` and `minmax()` to the case where items should automatically fill the available space, which it lists as a reason to choose Grid over flexbox. Its claim is qualified with "most" and concerns card grids specifically.